**Q: Right now I paste everything my agent learned previously into the first prompt of each run, and it's getting huge. Is there a better pattern with Claude?**

Use just-in-time retrieval through the Claude API's memory tool, `memory_20250818`. Instead of loading all prior knowledge into the opening prompt, you let it sit in the persistent `/memories` directory, and the agent pulls the relevant pieces on demand with tool calls.

In the Claude Cookbook context engineering tutorial (March 20, 2026), a follow-up research session started at 1,952 tokens of context. It listed `/memories`, then viewed the one notes file it found, about 2,700 tokens, and worked from there. The tradeoff is tool-call overhead for each read, and retrieval can only return what an earlier session saved.